One environment variable is enough to put a Claude Enterprise MCP tunnel stack behind your network's forward proxy. Connections to Anthropic are the only ones that use that forward proxy, which removes any need for an exclusion list in `NO_PROXY`. Write the forward proxy's address with an `http://` prefix, leave `HTTP_PROXY` unset, and hand the address to the tunnel client and the setup component in `HTTPS_PROXY`.